"Which trails near the lake are closed this week?" a hiker asks the assistant in an outdoor-gear shop's app, and the agent answers only from what it already knew. The shop's developer runs that agent on a self-hosted Claude Managed Agents server and expected it to look things up online.

Two tools give agents that ability: `web_search` searches the web, and `web_fetch` reads pages. On a self-hosted server, both work through the inference provider that serves the server's model requests, and both are off by default. A fresh installation therefore has no web lookups until the operator turns them on. After checking that the provider supports the tools, the developer adds this to the settings file and applies the change:

```yaml
web_tools:
  enabled: true
```

Search queries and fetched URLs can then carry session text to the provider's search service and to the sites that the agent reads.